A `git push` to `gitlab.com`, `bitbucket.org` or `github.com` can leave a `limited` Claude Managed Agents (beta) sandbox even when none of those names is in `allowed_hosts`. One networking flag opens them, together with `api.github.com`, `codeload.github.com`, `raw.githubusercontent.com`, `objects.githubusercontent.com` and `release-assets.githubusercontent.com`. It also opens five container hosts: `ghcr.io`, `download.docker.com`, `production.cloudflare.docker.com`, `auth.docker.io` and `registry-1.docker.io`. Uploads work because an open host takes any kind of request, not just downloads. The flag is `allow_package_managers` with the value `true`, and the hosts come from a list that Anthropic maintains and may revise.